An interview-practice coach holds long back-and-forth conversations with job seekers, sending the history, thinking blocks included, with each Messages API request. Since the move from Claude Haiku 4.5 to Claude Haiku 5.5, input token counts climb more steeply as a session goes on.

Part of the rise comes from the tokenizer, which counts approximately 30 percent more tokens for the same text, depending on content. Another part comes from retained reasoning. Thinking blocks are the content blocks for the model's thinking. Claude Haiku 4.5 keeps only those from the latest turn in context. Claude Haiku 5.5 keeps the ones from earlier turns as well, and they add input tokens.

This applies even to requests that never set `thinking`, since adaptive thinking is on by default on Claude Haiku 5.5. To remove the older blocks, the developer can use thinking block clearing.